**Placing an image so the server can clear it later**

An agent that renders charts with a tool has a choice about where each chart enters the conversation. Put in an ordinary user turn, the chart cannot be pruned by the Claude API, and deleting it from the client costs later reasoning on preserved-thinking models like Claude Mythos 5.2, whose `thinking` blocks are bound to prior history. Tool-result clearing, part of server-side context editing, does not count as an edit. The chart should therefore come back within the charting tool's own `tool_result`, an option ranked just below downscaling at ingestion.